**`CLAUDE_CODE_ENABLE_GATEWAY_MODEL_DISCOVERY`**

Setting this variable to `1` turns on gateway model discovery, in which Claude Code queries `/v1/models` on an Anthropic Messages gateway set with `ANTHROPIC_BASE_URL` and adds the results to the `/model` picker. It can be set in a developer's own environment or through managed settings.

```bash
export CLAUDE_CODE_ENABLE_GATEWAY_MODEL_DISCOVERY=1
```

Discovery is off by default, so that a gateway backed by a shared API key doesn't surface every model the key can access to every user.